A user who sees too many warnings in a contract summary learns to disregard the summary, and a red flag attached to every clause marks nothing. That reasoning lies behind a rule in the contract-review skill of Anthropic's Small Business plugin. Under the rule, Claude should omit any clause that is both boilerplate and fair, and should apply a red flag only where a term is genuinely non-standard.